For its post-game commentary, a chess site writes the first few words of Claude's answer itself: every request ends with an assistant message reading "Key moment:", so the reply picks up from there. The trick worked on Claude Opus 4.1. On Claude Opus 5.6, each of those requests comes back with a 400 error.

The trick is called prefill, meaning a request whose last turn is a partly written assistant message. Claude Opus 5.6 rejects it, which affects code moving from Claude Opus 4.5 or Claude Opus 4.1. The final assistant turn has to go, and there are two replacements:

- **System prompt instructions.** The site can tell Claude there to begin its commentary with "Key moment:".
- **Structured outputs.** If the site needs separate fields for the move number and the comment, it can supply a JSON schema for the response to follow.